Guardz is a plugin listed in the Claude marketplace at claude.com/marketplace/plugins/guardz. It brings the Guardz security data of a user's clients into Claude. The listing sums up its purpose in one line: "Prioritize client security risks, investigate incidents and prepare client updates with live Guardz data". All three of those jobs run on live data from Guardz.